**Q: My Claude API agent makes a dozen model calls per ticket. Is tuning each call worth it, or is the loop itself the problem?**

Look at the loop. In a multi-turn agent, each model call pays its own time to first token (TTFT), the wait before the model's first output arrives. A dozen calls means paying that wait a dozen times, which is why the number of calls is often the dominant term in an agent's latency.

Agent-loop efficiency attacks it in two ways. One is making fewer calls, for example with tools that accept several IDs at once. The other is letting calls overlap, for example by running independent subtasks concurrently as separate requests. These changes alter what the model sees or writes, so check quality on your eval as well as timing.